Before the season opens, an administrative assistant at an avocado farm must bring the reference lists up to date. There are new hires, a new supplier, a newly planted block and a rented storage shed, and the accountant wants another heading under which to group expenses.

These lists are catalogs in AGRI, the cloud farm-management platform, and the agri-mcp.tcit.cl connector lets Claude maintain them. Seven catalogs are covered: employees, products, providers, paddocks, warehouses, cost centers and task types. The assistant's new hires belong under employees, the supplier under providers, the block under paddocks, the shed under warehouses and the expense heading under cost centers. She asks Claude for each update, and Claude works directly inside her AGRI environment. An AGRI account is required, and the changes are made with her permissions as the connected user.